A help-desk automation controls both a web browser and the full desktop. Its dispatcher routes calls by tool name alone, and sometimes a request for a browser picture captures the whole desktop instead.

The cause is a shared name. On the Claude API, `computer_toolset_20260801` and `browser_toolset_20260801` are client toolsets, each declaring a set of member tools, and both have members such as `screenshot`. A custom tool might reuse a member's name as well.

A member call arrives as a `tool_use` block in which `name` is the member name and `toolset_name` is `computer` or `browser`. The `input` holds that member's parameters and has no `action` field. The developer should dispatch on the pair of `toolset_name` and `name`, so that `browser` with `screenshot` and `computer` with `screenshot` reach different handlers.